**I'm new to the Zoom Video SDK and running it on Linux. Roughly what are the moving parts if I want to broadcast a session out to a streaming platform?**

There are three, according to the Live Streaming (Linux) example in the video-sdk skill of the partner-built Zoom plugin for Claude, which lives in the GitHub repository anthropics/knowledge-work-plugins. It describes the typical pattern in this order:

1. Capture the raw audio and video.
2. Mux and encode that media as needed. Muxing means combining the audio and video into one stream, and encoding means converting the media to a suitable format.
3. Push the result to an RTMP or WebRTC destination. Both are protocols for delivering live media.

The example qualifies the middle step with "as needed", so the amount of muxing and encoding depends on your setup.